**Scope and Documentation rules in Anthropic's overengineering prompt**

Anthropic's sample prompt to minimize overengineering, a tendency of Claude Opus 4.5 and Claude Opus 4.6, contains a Scope rule and a Documentation rule. The first confines Claude to the requested work, and the second restricts what it annotates:

```text
- Scope: Don't add features, refactor code, or make "improvements" beyond what was
asked. A bug fix doesn't need surrounding code cleaned up. A simple feature doesn't need
extra configurability.

- Documentation: Don't add docstrings, comments, or type annotations to code you didn't
change. Only add comments where the logic isn't self-evident.
```